Giving a Managed Agent somewhere to keep information between sessions starts with creating a memory store, and there are two routes. In the Console, go to `https://platform.claude.com/workspaces/<workspace>/memory-stores`, press **New Memory Store**, and fill in the name and description. From a terminal, the preview `ant` CLI does it:

```bash
ant beta:memory-stores create --name <name> --description <description> --format json
```

Anthropic's "Agents that remember" workshop uses "cwc-memory" as its example store's name.